**Sites that an MCP App can't embed in Claude**

A dashboard reachable only by IP address, or by a private-network name like `app.internal`, can't be shown as an embedded site in an MCP App in Claude. The same goes for a page on one of Anthropic's own domains. A wildcard that spans a suffix shared by unrelated parties, `https://*.co.uk` for example, is turned down too. Claude refuses hosts such as these however the entry is written, even when the syntax is correct, so a developer should keep them out of the view's `_meta.ui.csp.frameDomains` list.